Claude Tag, the product that brings Claude into a team's Slack workspace, can be steered and corrected after it has been handed work. A person tags Claude in Slack to delegate a task and can then guide the work or fix what is wrong. How to steer and correct Claude Tag is one of the subjects taught in the Claude Academy course "Introduction to Claude Tag."